The API key route of the Claude Tag Amplitude connector uses two keys from one Amplitude project, the project's API key and a secret key. The connector sends them with HTTP Basic authentication, placing the API key in the username and the secret key in the password. Because Amplitude keys belong to a single project, each credential reaches one project's data. An organization with several Amplitude projects needs a separate key pair and credential for each of them.